**Our Claude apps gateway already runs `policy_mode: layered`. Since we aren't touching the config, upgrading to 2.1.321 shouldn't change which MCP servers people get, should it?**

It can change them. Claude Code 2.1.321 altered `policy_mode: layered` in the Claude apps gateway so that managed MCP servers add up over every matching policy, and that includes a policy with `match: {}`. The changelog warns that a gateway already on layered mode serves more after the upgrade. Unchanged configuration therefore doesn't mean an unchanged result: the managed servers from all matching policies are now combined.